**Q: The legal-clinic setup caps questions at 2-3 per turn. So one question with five sub-items still counts as one, right?**

No, subparts count separately. The cold-start-interview skill, the setup interview for the legal-clinic plugin in Anthropic's claude-for-legal repository, defines its limit as 2-3 answerable prompts per turn, and it states that one question with 5 subparts is 5 questions. The test it gives Claude is whether the user can answer without scrolling; questions that don't fit on one screen are too many. Where possible, the skill prefers structured tap-through questions, because they require neither scrolling nor typing.